**Q: I want longer, more formal write-ups from Claude Mythos 5.2. Will raising effort do it?**

Hardly at all. On Claude Mythos 5.2 and Claude Fable 5.2, the effort level barely changes how long the model's replies are. For these models it mainly governs thinking depth, latency and cost, so moving from `high` to `xhigh` isn't a way to get a longer document.

Length and tone belong in the prompt. Say what you want directly, for example: "Write a formal report of about five pages, with a section for each risk." The same applies in reverse when you need short or casual replies. Choose effort for how hard the task is, and use prompt instructions to shape the reply.